**Q: Our Claude prompt eval shows a red X on pull requests, so bad prompts can't get merged, right? I assumed failing the workflow was enough.**

Failing the workflow isn't enough. Without a branch protection rule, that red X is just a warning, and the pull request can still merge. To make your smoke eval (the small set of eval cases that runs on each pull request) really block a merge, turn on a branch protection rule that makes it a required check, meaning one that must pass before a pull request can merge. This rule belongs to the branch, not to the workflow file, so editing the workflow won't set it. With the rule on, a score below your threshold holds the merge until the prompt is fixed and the check goes green.